**`vo.embed()` with `voyage-4`: what comes back for two texts**

`vo.embed()` converts a list of texts into embedding vectors, where `vo` is a `voyageai.Client` from Voyage AI's Python package.

```python
import voyageai

vo = voyageai.Client()
texts = ["Sample text 1", "Sample text 2"]

result = vo.embed(texts, model="voyage-4", input_type="document")
print(result.embeddings[0])
print(result.embeddings[1])
```

For these two inputs, `result.embeddings` is a list of two vectors, and each contains 1024 floating-point numbers. Beyond `model` and `input_type`, `embed()` accepts a few other arguments.